**A Claude Code loop that ends after one week**

If a fixed-interval `/loop` or another recurring session task in Claude Code expires after 7 days when you expected 30, check which version created it. Seven days was the expiry period for recurring session-scoped scheduled tasks on releases earlier than v2.1.330, and any task made on those releases still carries that shorter limit. The 30-day expiry is the rule from v2.1.330 onward.